A scholarship-matching nonprofit has $6 of funding per student search. Its agent works in several threads and relies on web search, and the developer's first instinct is to enter exactly $6 as the limit.

A session budget in Claude Managed Agents (beta, header `managed-agents-2026-04-01`) bounds new work and is not an exact stopping point, so the cap belongs below the true ceiling. Once list cost, the running total at public list rates, reaches the cap, every thread pauses before its next model request. Requests already admitted finish, so model spend past the cap is at most one model request per thread. The tool calls in those responses still run, and their web searches ($10 USD per 1,000) and running time ($0.08 USD per hour) count too.

The developer estimates that margin for this workload and subtracts it, for example setting `max_list_cost` to `{"amount": "520", "currency": "USD"}`, or $5.20.